Recording sales calls in a customer relationship management (CRM) system is a task that Claude in Chrome can be used for. A salesperson who wants an example can go to Claude Academy at academy.claude.com/use-cases and find the entry tagged Sales and timed at 10 minutes, whose title is "Log sales calls to your CRM".